Outside the Claude API, AWS and Google Cloud, one more platform lets developers send prompts straight to Claude models through the Messages API. It does not restrict the Messages API to a subset of models, since all models are marked Available there, just as on the other six supported platforms. That seventh platform is Microsoft Foundry.